Events in Claude Managed Agents (beta) are the messages exchanged between your application and the agent. They include user turns, tool results and status updates. Events are one of the four core concepts of Managed Agents; the other three are the agent (model, system prompt, tools, MCP servers and skills), the environment (where sessions run) and the session (a running agent instance).